The Guidelines for Organizations Serving Minors are Anthropic's safeguards for organizations that let minors interact directly with products incorporating Anthropic's API(s). Their stated aim is to create a safer digital environment and to mitigate risks. Anthropic grounds them in its recognition that children have unique vulnerabilities and needs in digital spaces.